**Zoom Virtual Agent web lifecycle: six steps**

The Zoom Virtual Agent web lifecycle, as laid out by the virtual-agent skill of the partner-built Zoom plugin for Claude (anthropics/knowledge-work-plugins), runs in this order:

1. Inject the script with an API key and env.
2. Wait for readiness, through `zoomCampaignSdk:ready` or `waitForReady()`.
3. Register event listeners.
4. Execute control calls: `open`, `close`, `show`, `hide`, `endChat`.
5. Optionally refresh user variables with `updateUserContext()`.
6. Remove listeners during page teardown.

Only the fifth step is marked optional.